Amira Learning, maker of the AI reading tutor Amira, faced a specific challenge when it set out to add comprehension tutoring. Anthropic's case study describes it as creating AI that could engage students in sophisticated educational conversations about texts while maintaining strict safety standards for young learners. Meeting the challenge required bringing cutting-edge technology together with deep pedagogical expertise.